A climbing gym's route-setting agent talks confidently about wall schedules, but a fluent reply doesn't show which credential, if any, reached the protected schedule tool.

Session events settle it. The gym runs self-hosted Claude Managed Agents with a workload authorization grant (beta), meaning that the server gets the agent's OAuth access token through a `wag` credential in a vault. The developer starts a session with only that vault, asks for an MCP tool, and confirms the tool call if it waits. The session's events must contain an `agent.mcp_tool_result` event with the tool's answer.

The second test repeats this with no vault. Here the expected outcome is a `session.error` event showing `no credential is stored` for this MCP server's entry. If either test fails, the developer fixes the cause, waits 5 minutes and reruns all grant tests in new sessions.